`onSuspendParticipantsActivities`, `onAICompanionActiveChangeNotice`, `onMeetingTopicChanged` and `onMeetingFullToWatchLiveStream` are callbacks of the Zoom Meeting SDK's IMeetingServiceEvent interface. In that order, they fire when participants' activities are suspended, when AI Companion status changes, when the meeting topic changes, and when the meeting is at capacity; the last provides a livestream URL. The Zoom plugin's Windows guide declares them as follows:

```cpp
void onSuspendParticipantsActivities() override;
void onAICompanionActiveChangeNotice(bool bActive) override;
void onMeetingTopicChanged(const zchar_t* sTopic) override;
void onMeetingFullToWatchLiveStream(const zchar_t* sLiveStreamUrl) override;
```